An agency developer named Samir needs Claude to answer client messages in the correct conversation. He asks how Claude learns that a sending function exists and which arguments it takes.

In a Claude Code channel, an MCP server that pushes events into a session, the `ListToolsRequestSchema` handler provides that description. Claude queries it at startup to discover the server's tools, and `inputSchema` tells Claude what arguments to pass. This TypeScript handler advertises a `reply` tool with two required strings:

```ts
mcp.setRequestHandler(ListToolsRequestSchema, async () => ({
  tools: [{
    name: 'reply',
    description: 'Send a message back over this channel',
    inputSchema: {
      type: 'object',
      properties: {
        chat_id: { type: 'string', description: 'The conversation to reply in' },
        text: { type: 'string', description: 'The message to send' },
      },
      required: ['chat_id', 'text'],
    },
  }],
}))
```

`chat_id` names the conversation and `text` holds the message. `mcp` is the `Server` instance, and the schema is imported from `@modelcontextprotocol/sdk/types.js`. Channels are in research preview; Team and Enterprise organizations must enable them explicitly.